**Q: I blocked Google Drive on a custom role in Claude Enterprise, yet a teammate in that group still sees it. He has the User role. What went wrong?**

His role is the reason. Connector permissions on custom roles apply only to members whose role is set to "Custom." Anyone with the User, Admin, or Owner role sees every connector enabled for the organization, limited only by the organization-wide tool policies set per connector. Change his role to "Custom" and the custom roles assigned to his groups will govern his connectors. Testing the block from an Owner or Admin account won't show the effect either, because Owners and Admins always see every connector so they can configure it, regardless of any role's connector permissions.